A support-tools developer at a furniture retailer is adding Zoom cobrowsing to the company's help portal. Her team wants its own application to create the PINs and to decide what they look like, and she asks whether the Cobrowse SDK has a mode for that.

The answer is BYOP, short for Bring Your Own PIN. The partner-built Zoom plugin in Anthropic's knowledge-work-plugins GitHub repository covers it in its `cobrowse-sdk` skill, in the example file `examples/byop-custom-pin.md`, titled "BYOP Custom PIN". That page describes BYOP as a mode that lets developers control PIN generation and PIN format in their own application flow, which matches both of her requirements.

The example page itself contains no setup code. For the next step it points her to two references, "Authorization (official)" and "Get Started".